A research librarian is asked to verify the earlier studies cited in a draft protocol, and she needs to know what details each citation should carry. The protocol was generated with the clinical-trial-protocol skill from Anthropic's anthropics/healthcare repository.

In Step 4, the skill gives Claude a template for similar clinical trials that informed the protocol design (category B of Section 11, References):

```
[Authors]. [Title]. [Journal]. [Year];[Vol]:[Pages]. ClinicalTrials.gov Identifier: NCT[number].
```

Each entry thus has authors, title, journal, year, volume and pages, followed by the trial's NCT identifier from ClinicalTrials.gov, which gives the librarian a registry number to look up.

Background literature, category D, is handled separately. It holds key publications on the disease, the intervention mechanism and prior studies, cited in a standard format, either AMA or Vancouver style.